The `clusterIP` of the `kubernetes` Service in the `default` namespace shows whether a cluster's Service CIDR, the range it allocates Service addresses from, sits outside RFC1918. Some managed distributions allocate it that way, which matters for MCP tunnels on Claude Platform (research preview), because the tunnel proxy dials only RFC1918 addresses by default.

```bash
kubectl get svc kubernetes -n default -o jsonpath='{.spec.clusterIP}'
```

If the result is not in a private range, look up the Service CIDR and add it to `upstream.allowed_ips`. That list replaces the default, so include the private ranges other upstream MCP servers use.